User profile IDs are one reason to link a cloud account in Anthropic's Verification Portal, and sending them calls for a follow-up outside the portal. You link from the organization that creates your user profiles. When the linking is finished, you tell your Anthropic account team which accounts or projects you linked.